The Microsoft 365 connector is the route for linking a personal Microsoft account to Claude. A user opens Connectors in Claude on the web and adds it there. The Connect Microsoft 365 dialog offers two choices, "Personal account" and "Work or school account". For an Outlook.com, Hotmail, Live, or MSN account, the one to select is "Personal account".